**Org-level or per-workspace: at which scope does Access Transparency get enabled?**

Both scopes exist, and they are reached in different ways.

For the whole organization, contact your Anthropic account representative. Anthropic confirms that you meet the eligibility criteria and enables the feature at the organization level, which covers all workspaces.

The workspace route applies if your organization has Enterprise Frontier Safeguards or Enterprise Data Controls. No request is needed: Access Transparency turns on automatically for a workspace when you take certain steps there. This holds on Claude Platform, Claude Platform on AWS and Claude Models on Google Cloud (Anthropic managed). Workspaces where it isn't on get no records of human access by Anthropic personnel.